**I was about to add 3D CAD Converter to Claude, and I assumed the plugin was just one converter program with nothing else in the package. Is that right?**

Not quite. The Claude marketplace listing for the 3D CAD Converter plugin shows two included components. The first is called Cad Converter, and it is marked as running on your computer. The second is named contenta-cad, which is described as converting 3D CAD and mesh files with the 3D CAD Converter command-line tool, `cadconvert`. The plugin as a whole is presented as a way for an AI agent to use 3D CAD Converter on a Windows PC, working locally on your files.